**An OTLP endpoint that fails the cloud requirements**

The **OTLP endpoint** in Cowork monitoring (Team and Enterprise plans) is the URL of the organization's OpenTelemetry collector. When that URL misses a requirement for cloud sessions, such as starting with `https://` or using a hostname in place of an IP address, Cowork sessions that run in the cloud send no events to it. The settings can still be saved, and sessions on users' devices can send events to the same URL.